Marcus runs identity systems for a logistics company. A team's group looks different from last week, and he has been messaging colleagues one by one to find out whether anyone touched it. The Compliance API in the Claude API can show when the group changed. Its activity feed records a `group_updated` activity when a group is updated, and he can filter for that type:

```
GET /v1/compliance/activities?activity_types[]=group_updated
```

Each result has a `group_id`, the tagged ID of the updated group, which he compares with the group in question, along with an `actor` and an optional `created_at`. The same activity type covers two origins: an update by an RBAC (role-based access control) admin and an update through SCIM provisioning. A `group_updated` entry therefore does not by its type alone mean that an admin edited the group by hand.